**Limits on a prefill in the Claude Messages API**

A prefill is text written in an `assistant` message and placed last in the `messages` array. Claude continues from it, and the response holds only the continuation. Claude 4.5 and earlier models accept a prefill unless the model is retired on the platform in use. All other models return a 400 error for any prefill.

On Claude 4.5 and earlier models, three limits apply, and they don't all show up the same way.

The first concerns whitespace. A prefill whose last character is whitespace makes the API return a 400 error. The text `The answer is (` is acceptable, while the same words ending in a space are rejected.

The second concerns structured outputs, the feature that makes a response follow a JSON schema. A request that carries a prefill and also sets `output_config.format` gets a 400 error, so the two features can't share a request.

For both of these rejections, the `message` in the error says what caused it. Reading that field tells a developer whether to trim the prefill or to choose between the prefill and the schema.

The third limit produces no error at all. When a prefilled request also sets `thinking.type` to `enabled`, which asks for extended thinking, the API treats thinking as off. The response comes back with no `thinking` block.

| Prefill on Claude 4.5 and earlier | Result |
| --- | --- |
| Ends with whitespace | 400 error |
| Sent with `output_config.format` | 400 error |
| Sent with `thinking.type` set to `enabled` | No error, thinking treated as off |